**Anthropic's published plugins for Claude Cowork**

Anthropic publishes Claude Cowork plugins for common roles in knowledge work, including finance, legal, sales, marketing, customer support and product management. A plugin is a packaged set of skills built around a job. Each published one is built and maintained as a starting point. A user can install it off the shelf, customize it, or build their own plugin instead.